**Q: Self-hosted Claude Managed Agents on Kubernetes. How do I get code in and results out?**

For input, attach Git repositories to the session. For output, have the agent upload the files or push its commits:

```bash
git push
```

The Files API is a second option. It lets you attach files to a session and download the session's outputs.

All of this applies equally when Docker Compose runs your sandboxes. On both platforms the agent works in `/workspace`, its sandbox's working directory, and no API serves that directory directly. A typical code task therefore attaches a repository at the start and tells the agent to run `git push` once its changes are ready.